# Design note: the text that instructs Claude in a Claude Code session

Instructions reach Claude in Claude Code from command-line flags, project files and memory. Two releases in September 2026 changed how each of these is handled.

**Flags.** A shared prompt can live in a file while a short addition is typed for one run. Claude Code 2.1.283 (September 25, 2026) changed `--system-prompt` and `--append-system-prompt` so that each accepts its text form and its `-file` form together. The order is fixed, with the file's text first.

```bash
claude --append-system-prompt-file team-rules.txt \
  --append-system-prompt "Work only on the billing module today."
```

Here the contents of `team-rules.txt` come before the sentence about billing. Our convention follows from that order: stable rules go in the file and instructions for a single run go inline.

**Project files.** CLAUDE.md files, skills, agents and commands may contain prompting patterns written for older models. The same release added `/doctor prompt-audit`, which audits all four kinds of file for such patterns. It is also available as `/checkup prompt-audit`. We run it when reviewing these files.

**Memory.** Auto-memory content comes from `MEMORY.md` and from recalled memory notes. Claude Code 2.1.284 (September 28, 2026) improved auto-memory loading so that invisible characters, and tags that imitate Claude Code's own markup, are neutralized in both before they reach Claude. This step is part of loading. The prompt audit, by contrast, is a command that someone runs.